Update semantics in Claude Managed Agents (beta) describe how a request changes an agent, the reusable configuration that bundles a model, system prompt, tools, MCP servers and skills. The request is partial, so every field it leaves out keeps the value already stored. When the configuration changes as a result, the API generates a new version of the agent. Archived agents are outside all of this, because the API rejects every update addressed to them.